**I passed `confirm` to my computer toolset, so the SDK has safety covered now, yes?**

That covers one step out of five. Before running a driver for the beta computer toolset (Python or TypeScript SDK) against anything but a throwaway machine, you need all of these:

1. Isolate the desktop.
2. Gate actions that have real effects with `confirm`.
3. Keep terminals, run dialogs, and launchers off the desktop unless the task needs one.
4. Refuse input the desktop shouldn't honor.
5. Treat everything on the screen as untrusted.

Step 2 is the only one the SDK applies, and it does so through the callable you supply. Steps 1, 3, 4, and 5 rest with your driver and deployment. The security considerations for the computer use tool apply in addition.